**`USER 1000:1000` and the runner pod's `securityContext`**

These settings run a Claude Code self-hosted runner as non-root in Kubernetes, as required behind the self-hosted Agent Proxy (public beta). In the Dockerfile, add these lines after the lines that install the proxy's CAs and before `ENTRYPOINT`, and don't install `sudo`:

```dockerfile
RUN useradd --create-home --uid 1000 --user-group claude \
 && install -d -o claude -g claude /workspace
USER 1000:1000
```

Then add this to the pod template:

```yaml
spec:
  automountServiceAccountToken: false
  securityContext:
    runAsNonRoot: true
    runAsUser: 1000
    runAsGroup: 1000
    fsGroup: 1000
    seccompProfile:
      type: RuntimeDefault
  containers:
    - name: runner
      securityContext:
        allowPrivilegeEscalation: false
        capabilities:
          drop: ["ALL"]
```

A Job also needs `backoffLimit: 0` and `restartPolicy: Never`, so that Kubernetes doesn't start a runner again with the same secret.